"Who said yes is asked, never inferred" is a rule in the Claude for Manufacturing plugin's shared reply rules, `shared/replies.md`. It requires an approver's name to come from the person rather than from the session account, an email address, git config, the operating-system user or file metadata. The plugin gives its reason directly: "the person at the keyboard is often not the person whose name belongs on a quote release or a supplier award."